Skills over MCP is an extension to the Model Context Protocol (MCP), listed in specification version 2026-07-28. It provides rich, structured instructions for agent workflows, and those instructions are discovered and consumed through MCP. As with all MCP extensions, it is opt-in and needs explicit support from both client and server, negotiated through capabilities that clients declare per request and servers declare in their `server/discover` result.